`oauth.enterpriseManaged`, which lets an identity provider confirm people to a managed MCP server in Claude Desktop on 3P without a Connect press, also depends on how the app itself signs in. The app sign-in must be `inferenceIdpOidc` with `bearerTokenType` set to `access_token`, or `bootstrapOidc` with a `clientId` whose ID tokens the gateway never gets. Its `scopes` need `openid`, `profile`, `email` and `offline_access`. At the identity provider, that client must be allowed to connect to the service; in Okta, it is made an AI agent with `Client ID only`.